**An investor asking about a chart in a long annual report**

Gareth uploads a 240-page annual report to Claude and asks what the revenue chart on one page shows. Last week the same kind of question worked on a 40-page quarterly report, but this time the chart isn't analyzed.

Page count explains the difference. When an uploaded PDF has 100 pages or fewer, Claude analyzes its text together with visual elements such as images, charts and graphics. When a PDF has 101 to 1000 pages, Claude processes the text alone and leaves the visual elements unanalyzed.

For questions about wording, the full 240-page file is fine. For the chart, Gareth can export the relevant pages into a separate PDF of at most 100 pages and upload that shorter file.